A finance dashboard built on stored rows may understate Claude Enterprise spending for November and December 2026. Pull both months again and overwrite the old rows. A higher total does not mean anyone was charged more: some costs that used to appear only after a month closed started appearing during the month. That shift in timing was made on December 22, 2026 to the Claude Enterprise cost and usage reports.